**Bolta for Social Media: What the Plugin Does and What It Contains**

Bolta for Social Media is a plugin listed in the Claude marketplace. Its listing describes three kinds of work: planning, writing and scheduling posts in the user's own voice; keeping up a weekly posting habit through a feature called Bolta routines; and running campaigns for launches. One default governs all of this activity. In the listing's words, "By default nothing goes out until you say yes."

Four items come with the plugin. The first is a connector named Bolta, which connects to mcp.bolta.ai. The other three are components named bolta, clearing-house and community-triage. The capitalized Bolta and the lowercase bolta are separate entries: the former is the connection, and the latter is a component.

The bolta component has the broadest job of the three, which is running social media in Bolta. Its listed tasks include the following:

- It drafts posts in the user's voice.
- It decides what waits for the user's yes.
- It posts weekly with Bolta routines.
- It runs campaigns of 1-4 weeks for a launch or a sale.
- It answers comments.
- It sets up voice.

Several of these tasks line up with the plugin's overall description. Writing in the user's voice, weekly posting through routines and launch campaigns appear in both places. The bolta entry adds detail about campaigns: they last from one to four weeks, and a sale counts as an occasion for one just as a launch does. The approval default also has a counterpart here, since deciding what waits for the user's yes is among the component's tasks.